**HIPAA, CMEK, FERPA, and proxying self-hosted Claude Code sessions**

An organization that has HIPAA enabled, uses customer-managed encryption keys (CMEK), or has FERPA settings, as Claude for Teachers organizations do, can't use the proxy that adds saved credentials to requests from self-hosted Claude Code sessions. Existing agreements don't extend to it either: it falls outside Zero Data Retention, BAA, and CMEK agreements. The limits on who can use self-hosted environments, including those for Zero Data Retention, carry over too. The feature with these restrictions is the self-hosted Agent Proxy, which is in public beta.